Fable and Mythos models account for seven of the IDs that Claude Managed Agents (beta) supports for autonomous agents.

| Family | Supported model IDs |
| --- | --- |
| Fable | `claude-fable-5-2`, `claude-fable-5-1`, `claude-fable-5` |
| Mythos | `claude-mythos-5-2`, `claude-mythos-5-1`, `claude-mythos-5`, `claude-mythos-preview` |

An agent's definition includes its model, and any ID in this table can fill that role.